**Q: I heard Zoom deprecated JWT. Does that mean the JWT signatures we use with the Zoom Video SDK are on their way out as well?**

No. What is deprecated is the JWT app type on Zoom Marketplace. The authentication-flows guide in the partner-built Zoom plugin, in Anthropic's knowledge-work-plugins repository, states that this deprecation does not affect JWT token signatures used elsewhere, and it names the Video SDK as an example. The distinction is between a Marketplace app of the JWT type, which the guide says to migrate to Server-to-Server OAuth, and JWT signatures such as your Video SDK ones, which the deprecation leaves untouched.